Leaving out the agent's ID does not stop Claude Code's security check for Claude Managed Agents (beta), because the skill asks for it. You can skip that question by adding the ID right after the subcommand. Two things should be done beforehand: set up the `ant` CLI for the workspace that holds the agent, since the agent is read through it, and bring Claude Code to a current version with `claude update`. The check itself is `/claude-api managed-agents-secure`, from the bundled `claude-api` skill.